**Retrieving an agent with a gcloud access token**

The command `gcloud auth application-default print-access-token` prints an access token that goes into the `Authorization` header as a bearer token. The request URL names the project, the `global` location and the workspace ID, then continues with `/invoke/v1/agents/$AGENT_ID`.

```bash
curl https://claude.googleapis.com/v1/projects/$ANTHROPIC_GOOGLE_CLOUD_PROJECT/locations/global/workspaces/$ANTHROPIC_GOOGLE_CLOUD_WORKSPACE_ID/invoke/v1/agents/$AGENT_ID \
    -H "Authorization: Bearer $(gcloud auth application-default print-access-token)" \
    -H 'anthropic-version: 2026-10-21' \
    -H 'anthropic-beta: managed-agents-2026-04-01'
```

That request is how the beta Managed Agents endpoint Get Agent is called on Google Cloud (Anthropic managed).